**Sorting drill: which latency changes reach the combinations table?**

An illustrative measured latency search on a Claude API workload has measured four changes alone on its eval, each against the current setup.

| Change | Outcome |
|---|---|
| P | Shorter wait, same quality, same cost |
| Q | Shorter wait, higher cost per task |
| R | Seconds within the noise, point estimate faster |
| S | Seconds within the noise, point estimate slower |

**Statuses.** P is kept. Q is also kept, and because the record for every kept change notes whether it costs quality or money, Q is labeled a trade. R and S are both "can't tell", but only R stays in play, since its point estimate is favorable.

**Combinations.** Four sets result:

1. Everything off.
2. P, the kept change that is not a trade.
3. P plus Q.
4. P plus R.

Q and R are added in turn, so no set here holds both. All four sets run on every model, effort and thinking configuration carried forward, and a single table collects the numbers.

**Twist: the budget covers only part of the table.** Changes go first. The ones to retain are those with the largest measured effects, along with any change that moved the second wait, the waiting time tracked beside the chosen metric. R is the likely cut if its effect is the smallest and it left the second wait alone. Should the table still be too large, configurations are cut next, keeping the best one at no more than today's cost and the best one within the cost limit per task.